`tool_choice` values of type `any` or `tool` get a 400 error from Claude Opus 5.6:

```text
tool_choice: type "tool" and "any" are not supported for this model.
```

The token counting endpoint rejects the two types as well. These are the types that force tool use, so code that relies on them under Claude Opus 5, 4.8, 4.7, 4.6, 4.5, 4.1 or Claude Sonnet 5 has to change during migration. The parameter is spelled `toolChoice` in the Java and PHP SDKs and `ToolChoice` in C# and Go.